**We already tell people ourselves when their extra budget comes through. Will they also hear from Anthropic when I approve their spend limit request over the Claude API, and can I turn that off?**

They will, by default. When you call the Approve Spend Limit Increase Request endpoint (`POST /v1/organizations/spend_limit_increase_requests/{spend_limit_increase_request_id}/approve`), Anthropic emails the member who made the request. The email is skipped only when `suppress_notification`, an optional boolean in the request body, is set:

```json
{
  "amount": "50000",
  "suppress_notification": true
}
```

With this body, the member's per-user limit is written at `"50000"` minor units ($500.00 in USD), the request becomes `approved`, and Anthropic sends no email. Omit the parameter when you want the requester to get Anthropic's message.